It seemed tidy: receive the notice, process every waiting job, then answer. That is how a drone-survey company wrote the endpoint for its map-stitching agent, and the answer now goes out long after the sender has stopped waiting.

The endpoint serves a Claude Managed Agents self-hosted sandbox, in which your own worker runs the agent's tools and is woken by the `session.status_run_started` webhook. Draining means claiming and handling queued work items until none remain. Awaiting that drain inside the HTTP handler is a mistake, since a session run outlives the webhook delivery timeout. Acknowledge the delivery and move the drain to the background:

- Python: `asyncio.create_task`
- TypeScript: a detached promise
- Go: a goroutine off `context.Background()`

In Python, with `drain` as the coroutine that empties the queue, the fix looks like this:

```python
asyncio.create_task(drain())  # not: await drain()
return {"status": "accepted"}
```

Keep the process running until the drain completes.